All running sessions stopped, new sessions blocked, and the sandboxes of all sessions ended: that is what an agent goes through when risk detection pauses it in self-hosted Claude Managed Agents. The sandboxes are not restored on resume. Risk detection reviews agents for risks, and this pausing is switched on from the **Risk detection** page under **More actions**, with a confirmation step. The setting's name is **Auto-pause**.